Anyone avoiding deprecated models has six Opus choices on Claude Platform on AWS. The 5 generation offers `claude-opus-5-6`, `claude-opus-5-5` and `claude-opus-5`, for Claude Opus 5.6, 5.5 and 5. The 4 generation offers `claude-opus-4-8`, `claude-opus-4-7` and `claude-opus-4-6`, for Claude Opus 4.8, 4.7 and 4.6. A seventh model is still listed as available but carries a deprecation notice: Claude Opus 4.5, with the ID `claude-opus-4-5`.